**I'm almost through the Introduction to Claude Tag course on Claude Academy. Is there anything for checking whether my team actually does this stuff?**

There is. The Claude Academy course "Introduction to Claude Tag" includes a lesson on reviewing your team's habits, and it gives you a checklist intended for use after the course. You pick one of your channels and go through the list one habit at a time, ticking whatever you and your teammates already do with Claude there.

The checklist also points forward. Any row you answer "no" shows one thing to try and names the lesson that covers it. When all rows have an answer, you get a message to post to Claude in that channel so that it can start on the rest with you.